**Error handling that covers more than one code**

A handler that checks only for `sandbox_egress_restricted` misses some failures when approving a member's pending spend limit increase request on the Claude API. Every method of the API can also return the general HTTP errors, so code needs a path for those as well as for the endpoint-specific 403. This applies to `POST /v1/organizations/spend_limit_increase_requests/{spend_limit_increase_request_id}/approve`, the Approve Spend Limit Increase Request endpoint.